**Q: The openshell-policy quickstart parses shorthand for its audit data. I assume that's meant as a stopgap until OpenShell exports proper OCSF?**

That matches the architecture document. On OpenShell 0.1.2's docker driver, the supervisor cannot create `/var/log/openshell-ocsf.*.log` on its read-only root, and neither can the workload, so `ocsf_json_enabled` produces nothing on disk. The audit collector in this claude-quickstarts reference reads the gateway's stream instead. Among its open points, the document says that once OpenShell writes OCSF JSON somewhere the supervisor can write, or exports it, that upstream OCSF export should be preferred to parsing shorthand.